A maintainer reviewing a pull request for a Python Agent SDK project sees a colleague trying to switch on a pre-release feature with a string he guessed. She wants to know which strings are valid and where they belong.

Beta features are enabled through the `betas` field of `ClaudeAgentOptions`. The literal type for its values is `SdkBeta`, which has exactly one member:

```python
SdkBeta = Literal["context-1m-2025-08-07"]
```

Any other string falls outside the type. If the colleague's aim is a session with a 1M-token context window, the field to set is `model`. He can choose a model that has that window by default, such as `claude-opus-5-5`, whose sessions compact near 400K tokens by default, or the `[1m]` variant of a model that has one, such as `claude-opus-4-6[1m]`.